**`Schema (vendor: zod) does not implement Standard JSON Schema (~standard.jsonSchema)`**

`Schema (vendor: zod) does not implement Standard JSON Schema (~standard.jsonSchema)` is the error with which an MCP App view responds to `tools/list` when it runs `@modelcontextprotocol/ext-apps` 2.x and an app tool's schema comes from zod 4.1 or earlier. App tools are the tools a view registers for Claude to call. The error shows in the view's console at the **Verbose** level, in a line that starts with `Sending message`. Upgrading zod to 4.2 or later fixes it.